**Decision Guide: Which Zoom OAuth Flow Fits the App?**

The OAuth flows guide in the Zoom plugin, a partner-built Claude plugin in the anthropics/knowledge-work-plugins repository, maps each scenario to one flow and one grant type. Four questions cover its decision matrix.

**Is the app a Team Chat bot?** The Chatbot flow applies, with grant type `client_credentials`. The guide reserves this flow for a Team Chat bot only.

**Does the app run on a device without a browser?** TVs, kiosks and IoT hardware use Device Flow. The grant type is `urn:ietf:params:oauth:grant-type:device_code`.

**Is it backend automation on your own Zoom account?** Choose Server-to-Server (S2S) OAuth, grant type `account_credentials`. It fits work that needs account-wide API access and no end-user interaction. Three credentials are required:

- Account ID
- Client ID
- Client Secret

**Is it a SaaS app for other Zoom users?** Choose User OAuth, which the guide also calls User Authorization OAuth, with grant type `authorization_code`. Users authorize the app to act on their behalf, and the flow suits apps that need per-user access control. It also takes three credentials, though the set differs:

- Client ID
- Client Secret
- Redirect URI, which must match the marketplace app configuration

The last two questions turn on whose account the app touches. A script working across your own account points to S2S OAuth and needs an Account ID. A product that other Zoom users add and approve points to User OAuth and needs a Redirect URI.